`depth` and `workers_polling` show demand and liveness for a self-hosted Claude Managed Agents environment (beta). The first counts queue items waiting to be claimed, which is the figure for sizing the worker fleet. The second counts workers that have polled within the last 30 seconds, which tells you whether they are alive. C# and Go capitalize them as `Depth` and `WorkersPolling`, and Java and PHP spell the second `workersPolling`.